**An 80% reduction in prompt refinement time**

An 80% cut in the time spent refining prompts is the figure that ZoomInfo, a go-to-market platform, reported from using the prompt generator in the Anthropic Console. By the same account, the company built a new RAG application and got it to MVP in just a few days, and the feature "highlighted techniques I hadn't been using to boost performance." These claims, published in Anthropic's announcement of May 20, 2024, come from ZoomInfo's Principal Data Scientist, Spencer Fox.